**Q: Designing a classifier schema for Claude Haiku 5.5. Can `"Needs Review"` and `"Needs review"` be two separate categories in one enum?**

Avoid that. With structured outputs on Claude Haiku 5.5, or on any model numbered 5.5 or lower and Claude Mythos Preview, the capitalization of a returned `enum` value can differ from your schema. Two values that differ only in case can't be told apart reliably, so give the categories different words.

On the reading side, compare case-insensitively. In JavaScript:

```javascript
const allowed = ["Needs Review", "Approved", "Rejected"];
const normalize = (value) =>
  allowed.find((a) => a.toLowerCase() === value.toLowerCase());
```

This maps an output such as `"Needs review"` back to your canonical `"Needs Review"`. It only works when no two entries collide after lowercasing.